**A host that stays on the old SSH client for days**

On Windows, a live SSH connection in Claude Desktop holds on to whichever client opened it, and days may pass before it drops. Quitting the app and opening it again forces the switch immediately. Work in progress can be lost that way, since a turn still running on the remote host ends early if the restarted app can't rejoin the engine. Quitting and reopening is the way to make a new `sshTransport` value take hold without waiting.